A contractor named Tomasz has inherited three Zoom integrations. Each one posts to Zoom's token address with a different value in one field, and he can't tell which value belongs to which kind of app.

That field is the OAuth grant type, sent as `grant_type`. The OAuth flows guide in the Zoom plugin for Claude, found in Anthropic's knowledge-work-plugins repository, gives each of Zoom's four flows its own value:

- Server-to-Server (S2S) OAuth uses `account_credentials`.
- User OAuth uses `authorization_code`.
- Device Flow uses `device_code`, which the guide's request code spells out in full as `urn:ietf:params:oauth:grant-type:device_code`.
- The Chatbot flow uses `client_credentials`.

Tomasz can read the value in each request to `https://zoom.us/oauth/token` and identify the flow. A request carrying `account_credentials` is S2S OAuth, and one carrying `client_credentials` belongs to a Team Chat bot.